**Option order in `anthropic.NewClient` never matters, right?**

*I keep my Vertex option first for readability and was going to add the refusal fallback middleware after it, or maybe just on the few calls that need it.*

Neither placement works. In the Claude Go SDK, `betafallback.BetaRefusalFallbackMiddleware` is the client-side way to fall back to another model after a refusal. When it's combined with a `vertex.With...` or `bedrock.With...` option, it has to be passed to `anthropic.NewClient` before that option:

```go
client := anthropic.NewClient(
    option.WithMiddleware(betafallback.BetaRefusalFallbackMiddleware( /* ... */ )),
    platformOption, // your vertex.With... or bedrock.With... option
)
```

Listed after the platform option, or supplied on a single call, the middleware does nothing, and the failure is silent, so nothing alerts you to the mistake.